Knitters upload photos of hand-drawn stitch charts to a pattern app, and the developer wants row-by-row written instructions back. He also hopes that the same call can return a cleaned-up picture of the chart.

Claude Opus 5.6 (`claude-opus-5-6`) covers the first goal but not the second. It accepts text and images as input and responds in text only, so the redrawn picture has to come from somewhere else. Vision-heavy workflows are one of its typical uses, along with computer use, large-scale refactoring and complex systems engineering.

Two limits shape the design. The context window holds up to 1M tokens. The maximum output is 128K tokens on the synchronous Messages API, so the written instructions from one request must fit within that amount.